When results need to reach other people, or a report recurs, the Deepline plugin on the Claude marketplace can publish them as a view. That is a URL on views.deepline.com that stays fixed and displays what a Deepline Play returns, while every run is retained as a version. The skill that does this is build-view.